**Glossary of Inference hooks terms (Claude Enterprise)**

**Inference hooks.** A feature that forwards the content an organization has chosen to check to a server of the organization's choosing, and holds each item until a verdict comes back, before Claude processes it. Prompts and tool calls are checked by default. Checking uploaded files, along with their Microsoft Purview sensitivity labels (MIP labels), is in beta.

**AI security server.** The server that receives verdict requests and answers each one with allow or deny.

**Signing secret.** The webhook secret that lets the server verify the signature on every incoming request, the connection test included. It is generated the first time an endpoint is saved and is shown once. Copy it to secure storage then, because afterward it can be rotated but not retrieved.

**Off.** The state in which **Enforce verdicts** is switched off. No request goes to the server, and no content is inspected.

**Shadow.** The state in which **Enforce verdicts** is on and **Mode** is **Shadow mode**. The server sees the checked content and replies, but its denies block nothing.

**Enforcing.** The state in which **Enforce verdicts** is on and **Mode** is either **Allow the request** or **Block the request**. A deny blocks the request under both.

**Fail closed.** The behavior of **Block the request**, set through **Mode** under **Failure handling**: inference stops while the server is unreachable or its verdicts time out.

**Fail open.** The behavior of **Allow the request** in those same conditions: the request continues to the model uninspected. **Shadow mode** shares the dropdown menu with these two options, but it is a rollout tool and not a failure policy.